**Unset `ANTHROPIC_GOOGLE_CLOUD_PROJECT` versus unset `ANTHROPIC_GOOGLE_CLOUD_WORKSPACE_ID`**

`ANTHROPIC_GOOGLE_CLOUD_PROJECT` has backups in the beta SDK client for Claude Models on Google Cloud (Anthropic managed): first `GOOGLE_CLOUD_PROJECT`, next the project reported by Application Default Credentials, when the credential type carries one. `ANTHROPIC_GOOGLE_CLOUD_WORKSPACE_ID` has no such chain. With no workspace ID from any place, the client raises an error, except when the base URL is set or the route is organization-level, user profile or under `/v1/compliance/`.